Lowering effort and switching to Claude Haiku 5.5 are the two speed remedies for a customer support agent that started on Claude Opus 5.6, and they come in that order. Effort is a setting with levels, and reducing the level yields faster replies. The model change applies when retrieval-augmented generation (RAG), tool use or long prompts still leave the replies too slow after that adjustment.